`ThinkingConfigEnabled` with `budgetTokens(N)`, the Java SDK's fixed thinking budget, is deprecated on Claude Opus 4.6 and Claude Sonnet 4.6. Deprecated is a different status from removed: the removal applies to Opus 4.7+, Sonnet 5+ and Fable / Mythos 5/5.1/5.2, where the Claude API returns a 400 for a budget. For the two 4.6 models, the mode to use is adaptive thinking, which lets Claude decide when and how much to think:

```java
.thinking(ThinkingConfigAdaptive.builder().build())
```